# How to correct Claude Tag and make instructions last

Claude Tag runs a Claude Code session for each Slack thread in which you tag `@Claude` with a task. An instruction can go in one of three places, depending on how far it should reach.

## 1. For the task in progress, reply in the thread

In Claude Code you might interrupt, edit a file or reprompt. The Claude Tag equivalent is a reply in the Slack thread. A correction or an extra constraint arrives as a message, and Claude folds it into the running task.

## 2. For every thread in the channel, use channel memory

Channel memory is the set of instructions Claude keeps for a single Slack channel and reads in every session there. Use it when an instruction should outlast the thread you are in. To add one, tell Claude to remember it:

```text
@Claude remember for this channel: reports go out as tables
```

Later sessions in that channel read the instruction, so nobody has to repeat it in each new thread.

## 3. For the codebase, edit `CLAUDE.md`

Repository conventions stay in `CLAUDE.md`, checked into the repository. The file loads once Claude clones the repository, which happens when your message names a repository that an admin has granted to the channel.

## Sorting an instruction

Ask what the rule is about. How the code is laid out or installed is a repository convention and goes in `CLAUDE.md`. How the people in a channel want results presented is a channel convention and goes in channel memory. A one-off change to today's task needs only a reply.